Does a prompt of 300k tokens push accelerated Claude output into a higher per-token tier? It does not: the listed prices cover the whole context window, requests above 200k input tokens included. The most expensive listed pair is $16 for input and $80 for output, per million tokens, and it belongs to Claude Fable 5.2 and the limited-availability Claude Mythos 5.2. The feature being priced is fast mode, which speeds up output tokens per second by as much as 2.5x.